A robotics lab runs its agent's tools on a machine beside the test rig. The agent finishes analysing motor logs and reports that a summary was written, yet nothing is available to download through the Files API.

The lab is using a self-hosted sandbox in Claude Managed Agents (beta): an environment with `config: {type: "self_hosted"}`, where the agent loop stays on Anthropic's side while `bash`, file operations and code run in a container the lab controls through a worker. Such a sandbox has no `/mnt/session/outputs/` directory, and its worker doesn't upload deliverables, so the automatic capture found in cloud containers is absent.

The remedy has two parts. Pick an output directory under the working directory and name it by its full path in the agent's system prompt. Then collect the files from that directory with the lab's own code.